**Q: My understanding is that reg-gap-analysis only counts something as a breach-notification regime if it's a standalone statute. Correct?**

No. The reg-gap-analysis skill in Anthropic's privacy-legal plugin (claude-for-legal repository) describes a breach-notification regime as "standalone or embedded in a broader law," so notification rules sitting inside a wider privacy law belong to the category too.

Two neighboring categories are described just as briefly. A data broker or ad-tech regime involves registration, opt-out and deletion mechanisms. A cross-border transfer regime involves adequacy, mechanism and assessment requirements. All three are among the six rough categories that the skill uses when scoping what a new regulation changes, before Claude researches the specific requirements.